**Q: Which model do the different agents run on during the Claude Code Migration Kit's translation step? Can they just use whatever my session is on?**

A: They shouldn't inherit it. The prompt `prompts/04-translation-kickoff.md` tells Claude to set the model explicitly on every agent call. Implementers, which translate files, run on the value filled in for `[implementer model]`. Reviewers run on `[reviewer model]`. Fixers, which apply confirmed review findings, use the implementer model unless the Model plan says otherwise. The Model plan is the one signed off at the feasibility gate, and it supplies both placeholder values. An agent call that inherits the session default model counts as a deviation, and Claude is told to log it.